During a practice drill, an airline catering group discovers that its logout script can't run: nobody ever issued credentials for it, and the one person who can is on a flight. The group has three linked Claude Enterprise (claude.ai) organizations, one per kitchen region.

The Admin API's beta sign-out endpoint, `POST /v1/organizations/users/{user_id}/sign_out`, needs an Enterprise Admin API key, and that key should exist before any incident. The organization's primary owner creates it. Select the `write:members` scope for the sign-out, and add `read:members` if the script will use the same key to find people by email address.

One key won't cover the group. A `write:members` key works only in the organization where it was created, so each of the three primary owners creates a key for their own organization, and the script picks the matching one.